Archiving, for Workload Identity Federation (WIF) service accounts, federation issuers and federation rules in the Claude Admin API, is a soft delete. The operation is idempotent: archiving a resource that is already archived succeeds. Once archived, a resource is hidden from list results by default, and passing `include_archived=true` brings it back into them.